Access Transparency needs no manual activation on Claude Platform on AWS when you have Enterprise Frontier Safeguards (EFS) or Enterprise Data Controls (in beta on Claude Platform). It comes on for a workspace once you attach a customer-managed key to that workspace or turn on EFS for it. The feature, which records views of your data by someone at Anthropic, is enabled one workspace at a time, and you can't turn it off.